An integration that reviews past Zoom Phone calls may list call logs, pull an account's logs or one log's details, sync or delete a user's call logs, and get call QoS. It may also retrieve call recordings or a user's recordings, download a phone recording transcript, and update a voicemail's read status. For sub accounts, the classic Zoom OAuth scope associated with each of these APIs is `phone:master`, as recorded in the partner-built Zoom plugin for Claude (anthropics/knowledge-work-plugins).